Amara leads a small product team and spends too much time moving Claude Code output by hand: screenshots of diffs for reviewers, long pastes into Slack, a spreadsheet comparing design choices.

Claude Code artifacts, live web pages published from a session to claude.ai, replace those habits. She can ask Claude to:

* walk a reviewer through a pull request with annotated diffs
* render a dashboard from data the session already pulled
* place several design or implementation options side by side
* keep an investigation timeline that fills in while a long task runs
* publish a status board that pulls fresh data through MCP connectors each time someone opens it

For the Slack pastes, she sends a teammate a link instead, after sharing the page from its header, since an artifact starts private. Artifacts need a Pro, Max, Ultra, Team, or Enterprise plan and have further availability requirements.